# Worked Example: Scheduling a Zoom Meeting for a User

The partner-built Zoom plugin in Anthropic's knowledge-work-plugins repository includes the guide "Building a SaaS App with Zoom OAuth Integration". Its scenario is a multi-tenant meeting scheduling SaaS in which users authorize access to their Zoom accounts through User OAuth, and the app creates and lists their meetings, stores tokens securely per user, and refreshes expired ones automatically.

Suppose a user who has already connected Zoom submits a topic, start time and duration to `/api/meetings`. Middleware runs first:

```javascript
const zoomTokenMiddleware = async (req, res, next) => {
  const user = await db.users.findByPk(req.session.userId);
  
  if (isTokenExpired(user.token_expiry)) {
    const newTokens = await refreshToken(user.zoom_refresh_token);
    await updateUserTokens(user.id, newTokens);
    req.zoomToken = newTokens.access_token;
  } else {
    req.zoomToken = decrypt(user.zoom_access_token);
  }
  
  next();
};
```

An expired token triggers a refresh and a save. A valid token has to be decrypted, because the guide requires tokens to be encrypted at rest; its sample `encrypt` function uses Node.js `crypto` with `aes-256-cbc`, a key from `process.env.CIPHER_KEY`, and hex output. On either branch `req.zoomToken` ends up holding the access token.

The handler then calls Zoom:

```javascript
app.post('/api/meetings', zoomTokenMiddleware, async (req, res) => {
  const meeting = await axios.post(
    'https://api.zoom.us/v2/users/me/meetings',
    {
      topic: req.body.topic,
      type: 2, // Scheduled meeting
      start_time: req.body.start_time,
      duration: req.body.duration
    },
    {
      headers: { Authorization: `Bearer ${req.zoomToken}` }
    }
  );
  
  res.json(meeting.data);
});
```

The value `type: 2` requests a scheduled meeting, and the bearer header carries this user's access token. Zoom's response data is returned to the caller as JSON.